**Exported a `.mobileconfig` from Claude Desktop's configuration window. Anything to check before uploading it to the MDM?**

Yes, look at the profile's `PayloadScope` value first. It should be `System`, and if the exported file has anything else, change it to `System` before you upload. This check is part of deploying Claude Desktop's configuration as a machine profile, meaning a profile that the MDM installs for the whole Mac and not for one user account. Confirm too that the file holds the complete configuration, since each Mac should get one machine profile with every Claude Desktop key in it.